**Case study: EFS spread over three Google Cloud projects**

Enterprise Frontier Safeguards (EFS, in beta; Preview on Google Cloud) lets a platform keep its buckets and encryption key in the project that calls Claude or in another one. Consider a platform with three linked projects: *serve* calls Claude, *store* holds the `us` bucket, and *keys* holds an optional Cloud KMS key. Each setup task lands in a particular project.

| Task | Project |
| --- | --- |
| Key ring and key | *keys* |
| Pub/Sub and bucket notifications | *store* |
| First argument of `data_controls.update` | number of *serve* |
| `project_number` under `storage["buckets"]["us"]` | number of *store* |
| Google's retention and sharing settings off | all three |

In *keys*, `gcloud kms keyrings create` makes the ring, and `gcloud kms keys create` with `--purpose=encryption --protection-level=hsm` makes the key, in a location that fits the platform's data residency rules.

For *store*, the team enables `pubsub.googleapis.com` and runs `gcloud storage buckets notifications create` twice on the bucket with `--topic=efs-cases --event-types=OBJECT_FINALIZE`, once for `--object-prefix=review-cases/` and once for `--object-prefix=review-notices/`, so no Safety Case or Safety Notice is missed.

The Python SDK method `client.beta.organization.providers.google.projects.data_controls.update` then receives two distinct numbers. The bucket's project number and bucket name are read from Terraform's output.

The last row covers every linked project, because a project with Google's data retention or data sharing setting on for Claude models can have its requests retained by Anthropic outside the bucket. If *store* and *keys* are new, both settings are already off there. Should *serve* be older, the team checks it, and asks the Anthropic account team before changing either setting if the platform uses the Cyber Verification Program.